One tool, `new_accounting_issue`, makes up the entire tools list of a Claude marketplace plugin aimed at analyzing publicly traded businesses and generating investment ideas within Claude. The listing gives the tool's name only, without a description or parameters. The plugin whose listing names this tool is Canary Data.